**Design note: should our coding agent on Claude Managed Agents use a second model?**

**Options.** Anthropic has measured two ways to bring a second model into a Claude workload: an advisor and an orchestrator. The webinar "Building on the Claude Platform" demonstrates the pair, and the team should watch it before designing either.

**Evidence.** On Anthropic's internal benchmark of 134 repository coding tasks, Claude Opus 5.5 at `medium` effort acted as orchestrator for Claude Haiku 5.5 subagents at `medium`. With a 113-word delegation prompt, this cost 32% less than Claude Opus 5.5 alone at `medium` and passed 4.2 percentage points fewer attempts. Part of that loss, though not all, came from the evaluation's own rules on stopped and voided attempts.

**Order of work.**

1. Prompt caching comes first. It is the biggest lever that saves money at unchanged quality, and it suits every model and workload, including a later two-model design.
2. Model selection comes next. We will assess capability, speed, and cost across the Claude model family, using cost per completed task on our own tasks.
3. A multimodel trial follows only if a gap remains, because it trades quality for cost.

**Spending control.** Each trial session gets a session budget, the Managed Agents feature that sets a hard dollar cap on a session. Amounts are in cents, so a $5 ceiling is entered as "500".

**Method.** We will change one lever per experiment and log cost per task each time, as Anthropic's runnable cookbook notebook "cost optimization on the Claude API" does with a working agent.